**`web_fetch` and its allowlist**

`web_fetch` in Claude Managed Agents (beta) takes an `allowed_domains` list, and on this tool the list is a security control. Any URL the agent fetches can carry data to the site it points to, so name only the sites the agent needs. Set `allowed_domains` on `web_search` as well. Both tools need the list in every type of environment, because neither an `unrestricted` environment nor a self-hosted sandbox limits the web tools.